The Bird plugin, listed in the Claude marketplace, gives Claude tools for contacts and for contact properties. Its contact tools include `contacts_create` and `contacts_batch`. The listing shows six contact property tools: `contact_properties_create`, `contact_properties_get`, `contact_properties_list`, `contact_properties_update`, `contact_properties_archive` and `contact_properties_unarchive`. Bird is a communications plugin through which Claude sends email, SMS and WhatsApp messages and places calls.